**List Bundle Credentials: ordering and secrets**

The List Bundle Credentials endpoint of the Claude API (beta, `GET /v1/organizations/claude_tag/bundles/{bundle_id}/credentials`) sorts a Claude Tag Bundle's credentials by their `created_at` timestamp, newest first. The most recently created credential therefore leads the first page. The endpoint returns no secret for any credential, so it can tell you what a Bundle holds but cannot be used to read a secret value back.